An organization can have web search rejected even on a model that supports it, for instance after an admin has switched web search off. What the model itself supports is a separate matter, covering two server tools: web search and code execution. The Anthropic Terraform provider records it under `capabilities.server_tools` on each item of the `anthropic_models` data source. A true value in `supported` there means that one or both tools are supported, so it does not by itself confirm both.